A buy-side analyst has been asked to have a full financial model of a chipmaker ready for the investment team. A paragraph of figures in a chat window will not do, because his colleagues expect a spreadsheet file that they can download and open.

With the Kepler plugin for Claude, which connects his Kepler account to Claude, a request to build a model returns a downloadable Excel workbook. The plugin's Claude marketplace listing gives this sample request: "build a 3-statement model for NVDA." The workbook comes in addition to the sourced figures, and the listing says that every number is traced back to its source document, page and line item. The listing ties workbooks specifically to model requests, so the analyst phrases his message as a request to build a model for the ticker he covers.